**Video transcoding tool that takes a long time**

*I'd like the tool call to come back at once with some "in progress" marker instead of blocking until the transcode finishes. Is there a name for that on the Claude API, and can I keep my tool runner code?*

The name is async tools: a slow tool call gets answered right away with `status: "running"`. You can't keep the runner for it. The tool runner (the beta Claude SDK helper that executes tools and returns results automatically) doesn't support async tools, so the agentic loop has to be hand-written. This is one of the few exceptions to using the runner by default on the Messages API, alongside human-in-the-loop approval, custom logging, and conditional execution.